**Workflows off for one live demo**

Ben teaches a coding bootcamp and normally keeps Claude Code's dynamic workflows, the agent-based workflows Claude writes, switched on. For a one-hour demo he wants them off. His habit has been to edit his settings file before class and restore it afterward, and he sometimes forgets.

The environment variable `CLAUDE_CODE_DISABLE_WORKFLOWS` suits this better, because it turns workflows off for one session. His settings can stay as they are:

```json
{
  "enableWorkflows": true
}
```

While the variable is set, that `true` can't turn workflows back on.

The variable and the `disableWorkflows` setting can't undo each other either. Whichever of the two turns workflows off, the other can't restore them. `disableWorkflows: false` doesn't cancel the variable, and the variable offers no way around `disableWorkflows: true`.